Five controller-level AI Companion events are handled in the Zoom plugin's example for the Zoom Meeting SDK for Windows, part of Anthropic's knowledge-work-plugins repository. A participant's early turn-off arrives in `onAICompanionFeatureTurnOffByParticipant`, a toggle request in `onAICompanionFeatureSwitchRequested`, and the response to the app's request in `onAICompanionFeatureSwitchRequestResponse`. Features that cannot be turned off arrive in `onAICompanionFeatureCanNotBeTurnedOff`, and `onHostUnsupportedStopNotesRequest` reports a host client that doesn't support stopping Notes. The handler object is attached to the controller with `aiCtrl->SetEvent(&ctrlHandler)`, and its class implements `IMeetingAICompanionCtrlEvent`:

```cpp
class AICompanionCtrlEventHandler : public IMeetingAICompanionCtrlEvent {
```